No Fable model covers every platform when the requirement is valid thinking in turns kept after an API-written summary. Microsoft Foundry (hosted on Azure) lists none of the family for the compaction and preserved thinking beta. Amazon Bedrock lists one version. The Claude API, Google Cloud (Google managed), Anthropic-hosted Foundry and Claude Platform on AWS list two. The version with the wider reach, missing only from Azure-hosted Foundry, is Claude Fable 5.1; the one that Bedrock also lacks is Claude Fable 5.2.